**Decision guide: which Zoom Phone scope attaches or detaches something?**

Several Zoom Phone API endpoints link one thing to another or break that link. The granular OAuth scopes for them, meaning the permission strings listed per endpoint, appear in `granular-scopes.md` in the Zoom plugin of Anthropic's knowledge-work-plugins repository, which follows Zoom's developer docs. In each case below, attaching is a write action and detaching is a delete action. Each scope is listed with `:admin` and `:master` variants.

**Are you linking an entity to a device?** The resource is `device_extension`. Assign with `phone:write:device_extension` and unassign with `phone:delete:device_extension`.

**Are you giving a user a phone number?** The resource is `user_number`. Assigning is listed with `phone:write:user_number` and unassigning with `phone:delete:user_number`. These two endpoints are the exception within Phone Numbers: they alone are listed with a scope that has no suffix, alongside `:admin` and `:master`.

**Are you placing people in a phone role?** The resource is `role_member`. Add members with `phone:write:role_member` and delete them with `phone:delete:role_member`. To list the members in a role, use `phone:read:role_member`.

**Are you managing a private directory?** The resource is `private_directory_member`. Add members with `phone:write:private_directory_member` and remove one with `phone:delete:private_directory_member`. This group also has an endpoint for updating a member, which uses `phone:update:private_directory_member`. To list the directory's members, use `phone:read:list_private_directory_members`, whose resource is plural and begins with `list_`.